Running `/feedback` in Claude Code is the way to share feedback about the feature that has Claude make tool calls from JavaScript instead of asking for them directly. That feature is Code Mode. A user who has never enabled it will not have it in a session, since its default state is off. Anyone who relies on Code Mode should know that it is an experiment, and that any Claude Code release could alter it or remove it.